Some defects in an evaluation of a Claude application can make its scores point the wrong way, while others only make the scores noisier or less general and leave the conclusion standing. A reader needs to hear about the first kind before the second. A non-deterministic judge or reachable ground truth, for instance, belongs at the top of the write-up, and a flaw that merely narrows generality belongs lower down. Ordering the findings by this distinction is what ranking by severity means in an eval audit.